Inheriting an older model's default effort level is a possible side effect of adding a model entry on a self-hosted Claude Managed Agents server. The newer model may then run at a default that was meant for a different one. To avoid that, state the level explicitly each time you write a model entry by setting its `effort_default`.